As the on-call engineer for a fleet of scheduled Claude Code jobs, Nnamdi wants billing and sign-in trouble routed to an administrator and capacity trouble merely logged. His current approach searches log text for keywords.

When `claude -p` runs with `stream-json` output, Claude Code emits a `system/api_retry` event before it retries a failed API request. The event's `error` field is a string naming the error category, which gives him a fixed value to branch on. The value is one of `authentication_failed`, `oauth_org_not_allowed`, `account_on_hold`, `billing_error`, `rate_limit`, `overloaded`, `invalid_request`, `model_not_found`, `server_error`, `max_output_tokens`, `cloud_credential_error`, or `unknown`.

```bash
jq -r 'select(.type == "system" and .subtype == "api_retry") | .error'
```

Nnamdi's routing rule can send `billing_error` and `authentication_failed` to the administrator, log `rate_limit` and `overloaded`, and keep a fallback branch for `unknown`.